**How much Salesforce quota is left, and roughly how many records exist**

An integration that needs to know how many daily API requests, how much data storage or how many daily bulk batches a Salesforce org has left can read a `Max` and a `Remaining` figure for each. Those figures appear under names such as `DailyApiRequests`, `DataStorageMB` and `DailyBulkApiBatches` in the response to `GET /limits`. For an approximate count of the records in particular objects, a comma-separated list of API names goes in the `sObjects` parameter of `GET /limits/recordCount`. Anthropic's claude-tag-plugins salesforce plugin documents both REST endpoints.

```
GET /limits/recordCount?sObjects=Account
```